**Glossary: labels attached to Claude API latency findings**

These terms describe how far a latency result on the Claude API can be trusted. "The eval" is the project's set of tasks scored for quality.

**Win.** A change for which the eval shows that quality held and a measurement shows that the wait fell, on this workload.

**Probe timing.** A timing taken on one request shape. It suits prompt caching, a shorter prompt or a per-call setting. It reveals nothing about quality, so a change with a good probe timing is not a win until it has also been through the eval.

**Noise.** The gap between two runs of the same, unchanged setup on the eval.

**Can't tell.** The verdict for a difference that sits inside the noise. It must not be rewritten as "no change".

**Direction.** The kind of result obtained when the budget cannot pay for repeats on the whole eval and a slice is used. It indicates which way the wait moved and is not quoted as a number.

**Measured.** A tag on a diff whose change was both timed and checked on the eval.

**Quality not checked.** A tag on a diff whose change was at most timed. Timings from a project with no eval carry this label.

**Proposed.** The third tag for a diff. An edit is a proposal until it is measured, and without an eval all changes are proposals.

**One diff per change.** The practice that makes those three tags usable: each latency edit is delivered separately, so that its effect can be distinguished from the others.